**`session.status_idle` (Claude Managed Agents)**

`session.status_idle` is the event type that shows a Claude Managed Agents session has gone idle. One way to wait for it in Python is to poll `client.beta.sessions.events.list` and check the last event, with a deadline so the loop cannot run forever. The Claude Cookbook prompt versioning tutorial published April 7, 2026 polls every second for up to 60 seconds:

```python
deadline = time.time() + 60
while time.time() < deadline:
    events = client.beta.sessions.events.list(session.id).data
    if events and events[-1].type == "session.status_idle":
        break
    time.sleep(1)
else:
    raise TimeoutError(f"session {session.id} did not idle within 60s")
```